A bioinformatics developer named Tomás has built a plugin that adds a small command-line program for looking up gene identifiers on a remote database. He assumes that every lab installing it must ask its administrator to put the database's address on the permitted-hosts list, and he has started drafting those instructions.

That step isn't needed for Chat in Claude Desktop on third-party (3P). The advanced file analysis sandbox is the isolated local VM where Claude runs code in Chat. A command-line tool that a plugin adds to this sandbox can reach the hosts that its plugin declares, and those hosts don't have to appear in `allowedEgressHosts`. Tomás declares the database host in his plugin.

Other sandbox commands remain limited to `allowedEgressHosts` and get no host at all when it is unset or empty. Sandbox network access requires Claude Desktop 2.42304.0 or later.